A branch librarian notices that the monthly new-arrivals newsletter never went out. The agent that drafts it lost access to the mailing tool two weeks earlier, and nobody was told. The developer wants to hear about such failures instead of discovering them later.

The agent runs on Claude Managed Agents (beta), and the mailing login is an `mcp_oauth` credential in a vault, the per-user store of credentials. The platform refreshes an expired access token during its periodic re-resolution of credentials. Subscribing to the webhook event `vault_credential.refresh_failed` gives notice when that refresh cannot be done.

Two situations trigger the event: the refresh token is invalid, or the OAuth server returned an irrecoverable error. It concerns `mcp_oauth` credentials specifically. On receiving it, the backend can call `POST /v1/vaults/{vault_id}/credentials/{credential_id}/mcp_oauth_validate` to diagnose the cause and decide how to respond.